**I was about to type `claude-haiku-5-5@` plus a date for our Google Cloud deployment, like the old Haiku string. What date goes there?**

Leave off the `@` and the date. On Claude Models on Google Cloud (Google managed), the Claude Haiku 3.5 ID `claude-3-5-haiku@20241022` is replaced by plain `claude-haiku-5-5`:

```text
Before: claude-3-5-haiku@20241022
After:  claude-haiku-5-5
```

Claude Haiku 3.5 is retired on that platform. Changing the string doesn't finish the migration to Claude Haiku 5.5. Your code also needs the changes that apply to Claude Haiku 4.5 code, followed by the ones for older Haiku models, such as newer code execution and text editor tool versions and handling for the `refusal` and `model_context_window_exceeded` stop reasons.